Create Federation Rule and List Federation Rules are Claude API endpoints that use the same path with different HTTP methods.

```
POST /v1/organizations/federation_rules
GET  /v1/organizations/federation_rules
```

The POST form creates a federation rule, and the GET form lists federation rules. An OAuth access token with the `org:admin` scope is required for both, and Admin API keys are not accepted for either one.